**Vercel deploy, Zoom Meeting SDK Web. Where do the SharedArrayBuffer headers go?**

That depends on whether the project uses Next.js. The partner-built Zoom plugin in Anthropic's knowledge-work-plugins repository shows both setups for cross-origin isolation, which the shared-memory API SharedArrayBuffer requires. A Next.js project returns the headers from `async headers()` in `next.config.js`:

```javascript
module.exports = {
  async headers() {
    return [
      {
        source: '/(.*)',
        headers: [
          { key: 'Cross-Origin-Opener-Policy', value: 'same-origin' },
          { key: 'Cross-Origin-Embedder-Policy', value: 'require-corp' },
        ],
      },
    ];
  },
};
```

Any other project uses the `headers` array of `vercel.json`:

```json
{
  "headers": [
    {
      "source": "/(.*)",
      "headers": [
        { "key": "Cross-Origin-Opener-Policy", "value": "same-origin" },
        { "key": "Cross-Origin-Embedder-Policy", "value": "require-corp" }
      ]
    }
  ]
}
```